# A field guide to Claude models, sorted by how far thinking can be controlled

Claude models fall into a few groups according to how they treat the `thinking` field of a Messages API request. Three settings separate the groups: the behavior with no field, `{"type": "disabled"}` (no thinking, sent with no other fields), and `{"type": "enabled"}` (extended thinking, a deprecated mode that thinks against the required `budget_tokens`). Adaptive thinking means that Claude determines whether and how much to think.

**Adaptive by default, `"disabled"` refused.** Claude Fable 5.2, Mythos 5.2, Opus 5.6, Sonnet 5.6, Opus 5.5, Sonnet 5.5, Fable 5.1, Mythos 5.1, Fable 5, Mythos 5, and Mythos Preview answer `"disabled"` with a 400 error. Mythos Preview is the only member that takes `"enabled"`; the rest return a 400 error for it.

**Adaptive by default, can be switched off.** Claude Sonnet 5 accepts `"disabled"`. Claude Haiku 5.5 and Opus 5 accept it at `low`, `medium`, or `high` effort and return a 400 error at `xhigh` or `max`. All three refuse `"enabled"`.

**Off by default, no budget mode.** Claude Opus 4.8 and Opus 4.7 do not think unless the request asks for it. They accept `"disabled"` and return a 400 error for `"enabled"`.

**Off by default, budget mode available.** Claude Opus 4.6, Sonnet 4.6, Opus 4.5, and Haiku 4.5 also start with thinking off and accept `"disabled"`. All four run extended thinking when sent `"enabled"`, and on Opus 4.6 and Sonnet 4.6 that value is marked deprecated.